When exact packing of struct fields cannot cut a Solidity contract's storage far enough, `uint256` values can be quantized with `uint-quantization-lib`. That step is conditional: it applies where fitting the fields into fewer 256-bit slots is not enough. Both techniques aim to lower the storage that the contract pays for, and the Claude marketplace listing for the Solidity Workbench plugin attributes them to its skill named `storage-optimizer`.